**Getting the contents of an MCP resource (TypeScript Agent SDK)**

When an agent running on the Claude TypeScript Agent SDK reads one MCP (Model Context Protocol) resource, the data comes back in an array called `contents`. Only `uri` is guaranteed on each item, so handling code should allow for missing `text`, `mimeType` or `blobSavedTo` values. A top-level `error` string may also appear next to the array. This shape is `ReadMcpResourceOutput`, and it belongs to the tool named `ReadMcpResourceTool`.

```typescript
function texts(output: { contents: Array<{ uri: string; text?: string }>; error?: string }) {
  if (output.error) throw new Error(output.error);
  return output.contents.map((item) => item.text ?? "");
}
```